Attaching a customer-managed encryption key (CMEK), a key held in your own key management service, to a Claude Platform workspace is permanent. On Claude Enterprise, the matching action is adding the key to the organization, and it is equally irreversible. Once attached or added, the key can't be removed and can't be replaced. Its protection covers data written after the key takes effect.